**Q: I don't run scripts as cluster admin without knowing what they do. What does `install-agent-sandbox.sh` actually do, and what tools does it need?**

The script installs the Agent Sandbox controller, which manages the pods of Claude Managed Agents sandboxes, on Kubernetes clusters other than GKE. It works in four stages:

1. It downloads the manifest of the Agent Sandbox release.
2. It refuses the manifest if its SHA-256 is not the recorded one.
3. It applies the manifest with the controller's image pinned by digest.
4. It waits up to three minutes for the controller to start.

The machine that runs it needs `kubectl`, `curl`, `awk`, `mktemp`, `tr`, and either `sha256sum` or `shasum`.